Felix is wiring a lookup function into a customer-support agent built on Claude and needs to settle what goes in, what comes out and how many results to hand back. The Claude Cookbook's Python recipe "Tool search with embeddings" offers a ready contract for semantic search, which ranks tools by similarity of meaning:

```python
def search_tools(query: str, top_k: int = 5) -> list[dict[str, Any]]:
```

`query` is a natural-language description of the tool that is needed. `top_k` is the number of top tools to return, and it defaults to 5. The return value lists the tool definitions most relevant to the query, each in a dictionary with a `"tool"` key and a `"similarity_score"` key. To get a shorter list, Felix overrides the default as the recipe's test does:

```python
test_query = "I need to check the weather"
test_results = search_tools(test_query, top_k=3)
```